Yesterday's numbers must never be passed off as today's in a morning production report, and a section must never get smaller without anyone being told. For that reason a failed overnight export is flagged prominently rather than covered with the previous day's data, and a single line's missing export is named while the rest of the data is still reported. These instructions to Claude come from `daily-production-report`, a skill in Anthropic's Claude for Manufacturing plugin.